**Losing permission rules while blocking Code Mode**

An organization can sideline its own Claude Code permission rules by blocking experimental Code Mode in the wrong place. When the blocking variable arrives through a new higher-ranked source, with server-managed settings as one example, Claude Code's default is to ignore the permission rules and most other settings in the policy already deployed. To avoid that, edit what exists: the `env` block of your MDM policy or managed settings file, plus any server-managed settings already delivering a policy. Each of them gets this entry:

```json
{
  "env": {
    "CLAUDE_CODE_EXPERIMENTAL_CODE_MODE": "0"
  }
}
```